Luis manages influencer partnerships at an agency, and one client sells snacks on TikTok Shop. His week revolves around video makers, product samples and invitation messages, so he asks which functions of the client's Claude add-on deal with those three things.

In the AfterShip Channels for TikTok Shop plugin for Claude, the creator tools are these five:

- `search-creators`
- `resolve-creators`
- `get-creator`
- `get-creator-lists`
- `get-creator-list`

Samples have two tools, `get-samples` and `get-sample`. Outreach also has two, `get-outreaches` and `get-outreach`. Several names come in plural and singular pairs, so Luis should read them carefully: `get-creator-lists` and `get-creator-list` are separate entries. According to the plugin's Claude marketplace listing, its affiliate features help sellers discover relevant creators and influencers, find the right partners for their products and video content, and prepare creator outreach.